Aiko works in finance at a mobile games studio and must reconcile an event table of about 300 million rows against another system. An estimate won't do, because the totals have to match exactly.

She plans to profile the table with `/explore-data`, a skill in Anthropic's Data Analyst plugin that reports on a dataset's shape, quality and patterns, including row counts, null rates and distinct counts. One of the skill's tips applies directly to her: for very large tables, defined as 100M+ rows, profiling queries use sampling by default. The tip adds, "mention if you need exact counts."

Her table is well over that threshold, so the default applies. When she runs the command, in the form below, she also states that she needs exact counts rather than sampled results.

```
/explore-data <table_name or file>
```